A TLS-intercepting forward proxy used with the Claude Enterprise MCP tunnel stack has two header duties. It must pass the `anthropic-beta` header unchanged in the setup component's requests to `api.anthropic.com`, and it must keep the `Authorization` header out of its logs. Both duties hold whether you exempt the tunnel client from interception or inspect all connections.